Sending an end customer's user profile ID too early is one way to see a `400` from Claude in Microsoft Foundry. For deployments hosted on Anthropic, an ID belonging to a profile in your Claude API organization is refused with that status as long as the organization holding your Foundry resource is unlinked. After your Anthropic account team confirms the link, put the ID in the `anthropic-user-profile-id` header of each request.